**Q: Max vs. Ultra: how much API credit per month?**

The Claude Max plan includes $100 a month in credits for the Claude Platform, and the Ultra plan includes $200 a month. These credits pay for building Claude into your own apps and agents with the Claude API, so Ultra gives a developer twice the monthly amount that Max does. You have to claim the credit by linking a Claude Console organization to your plan, and unused credit expires at the end of each billing cycle instead of rolling over.